**Q: I want to sync some throwaway groups from a test Okta instance into Claude. Subsidiary admins won't see those, will they?**

They will. Until group availability is available, every Enterprise child organization admin in Claude centralized management can see every synced group from every identity provider under the parent organization. Groups from a test identity provider are included, even when that provider exists only to try changes on a sandbox domain such as northwind-sandbox.com. Child organization admins can also see which identity provider each synced group came from, so name your test groups with that audience in mind. Multiple identity providers are in beta for parent organizations enrolled in centralized management, on Enterprise plans and Claude Platform.